Brand.ai, a brand management platform built on Claude, let a single copywriter manage 600 pieces of content, according to Anthropic's case study on the company. The same list of results says the platform maintains brand consistency across thousands of global touchpoints, the places where audiences meet a brand. These two figures describe scale from different sides: how much content one person can handle and how many places the brand stays consistent.